**Q: There's a checkbox about minting credentials when I connect Google Cloud to Claude Tag. What does it do, and can I go easier on IAM if it's ticked?**

**Block requests that mint new credentials** is a setting on Google Cloud identities in Claude Tag's federated agent access, and it is on by default. While it's on, Agent Proxy, the component that screens Claude's requests for this block, refuses requests to Google's credential-minting and credential-delivering endpoints, including over gRPC. The refusal happens before the request reaches Google, so it applies whatever IAM would allow.

Don't loosen IAM because of it. The block is best effort and doesn't replace least-privilege IAM, so grant the identity only the permissions that Claude needs.